Tidying up configuration for a recipe-conversion agent, a developer at a cookbook publisher finds a block that names a namespace, a label and a port number. It looks like boilerplate, and she considers deleting it.

The block should stay. In a Kubernetes install of self-hosted Claude Managed Agents, the servers run in the namespace `cma-server`, while the dispatcher and the sandbox pods, where the agent's shell and file tools run, live in `cma`. The `egress.cmaServer` setting in `cma-values.yaml`, the values file of the sandboxes chart, opens the network path to those servers. It identifies the server pods by namespace and by the label `anthropic.com/role: server`, and names port 8400, where the server listens.

```yaml
egress:
  cmaServer:
    pods:
      namespace: cma-server
      matchLabels:
        anthropic.com/role: server
    port: 8400
```

The same `cmaServer` block sits under `egress` beside the `mode` setting in both a `publicInternet` configuration and a `closed` one.